**Q: Bonsai plugin for Claude: what does it cover?**

Bonsai's Claude marketplace listing names six key feature areas:

1. **CRM** (customer relationship management): contacts, companies, notes and client history.
2. **Deals**: leads, deal values and pipeline stages.
3. **Proposals and contracts**: drafts of proposals, contracts and quotes from your templates.
4. **Projects**: budgets, tasks and due dates.
5. **Time tracking**: hours logged to a project or task, and unbilled time.
6. **Invoices**: one-off, recurring or subscription invoices.

Bonsai is a business tool for freelancers, solopreneurs and consultants, and these areas are used by connecting it to Claude and asking for what you need.